Snowflake's Claude integration gives customers three interfaces for accessing Claude: SQL, Python and REST API. Anthropic's case study on Snowflake describes these interfaces as familiar and says that offering them helps with easy adoption. Access happens with Claude running inside Snowflake's security perimeter, where customers keep their data governed.